TypeScript 4.5 is the oldest version of the language that Anthropic's library for reaching the Claude API through AWS Bedrock supports, and later versions are supported too. A project still on something older than 4.5 sits outside that range. The library with this requirement is the Anthropic SDK for AWS Bedrock, published on npm as `@anthropic-ai/bedrock-sdk`.